A podcast hosting service turns each transcript into show notes with the same JSON fields every time. To get that shape, an engineer compels Claude to call a pretend function named `save_notes`, then harvests the arguments. No code ever runs behind it. After a move to Claude Fable 5.1, these requests fail with a 400 error.

The trick depends on forced tool use, meaning `tool_choice` of type `tool` or `any`. Claude Fable 5.2 and 5.1, Claude Mythos 5.2 and 5.1, Claude Opus 5.6 and 5.5, and Claude Sonnet 5.6 and 5.5 reject both types regardless of thinking settings. When the goal is a response in a fixed JSON shape, the alternative on the Claude Messages API is structured outputs, with `tool_choice` left at `auto`. Strict tool use serves a different goal, which is tool inputs that match a schema.